# Troubleshooting: work continued in another region after a model was removed

**Applies to:** Claude Desktop on third-party (3P), version 20.10192.0 or later.

**Symptom.** An administrator removed an entry from `inferenceModels`, the list of models that the picker offers. A chat, task, scheduled task, project, or Code session that used the entry now runs on a model in another region or on another gateway route, and the user saw no prompt.

**Background.** Claude Desktop switches without asking. It learns the region or route from the text around the model's name in the ID, for example `eu.anthropic.` in `eu.anthropic.claude-opus-5`. For a removed model, it looks for a listed model of the same family that is the same version or newer, and it favors IDs with matching parts without requiring them.

**Check these causes:**

1. **The replacement matches the first entry.** An ID that shares its parts with the first entry of the list is an allowed replacement, even if the removed model had other parts.
2. **The removed model had a `global.anthropic.` ID.** Such work can move to any listed ID.
3. **Nothing replaced the model.** The work then goes to the default model (the first entry), wherever it runs.
4. **`alwaysStartWithDefaultModel` is `true`.** This key makes every new conversation and session begin on the default model and its default effort level. It also sends work whose model has left the list to the default model. One exception applies in version 20.24353.0 or later: a project chat's thread first tries the model saved in the project's settings.

**Fix.** If work should stay in one region, put only that region's model IDs in `inferenceModels`. A scheduled task goes back to its own model if that model is listed again.